# Worked example: keeping every stats update from a Zoom Probe SDK run

Suppose a developer wants two things from one network diagnostic with the Zoom Probe SDK (`@zoom/probesdk`): the final report and a record of the `stats` objects delivered along the way. The Comprehensive Network Diagnostic Pattern, an example in the Zoom plugin for Claude, does this in a function called `runComprehensiveDiagnostic()`.

```javascript
import { Prober } from "@zoom/probesdk";

const prober = new Prober();

export async function runComprehensiveDiagnostic() {
  const jsUrl = "";
  const wasmUrl = "";

  const config = {
    probeDuration: 120 * 1000,
    connectTimeout: 20 * 1000,
    domain: "zoom.us",
  };

  const statsHistory = [];

  const report = await prober.startToDiagnose(jsUrl, wasmUrl, config, (stats) => {
    statsHistory.push(stats);
  });

  return {
    report,
    statsHistory,
  };
}
```

**Configure the run.** The `config` object names `"zoom.us"` as the `domain`, gives `probeDuration` the value `120 * 1000`, and gives `connectTimeout` the value `20 * 1000`.

**Prepare a place for the updates.** An empty array, `statsHistory`, is declared before the diagnostic starts.

**Start the diagnostic.** The method `startToDiagnose` takes `jsUrl`, `wasmUrl`, `config` and a callback, in that order. During the run the callback receives `stats` objects, and here it does only one thing with each, which is to push it onto `statsHistory`.

**Collect the results.** The awaited call resolves to the final report, and the function returns an object holding both `report` and `statsHistory`.

The one-line callback agrees with the notes that accompany the pattern: "Use stats callback for realtime charting; keep callback lightweight." A developer who adds a live chart would feed it from this callback, and the advice to keep the callback lightweight still applies.